A florist lives far from any of the ten cities on Anthropic's fall workshop tour, and she hopes someone closer to home can teach her in person. Community-run Claude workshops are the option to watch for. With the fall release of Claude for Small Business, Anthropic said it would announce such workshops in the coming weeks, hosted by Approved Claude SMB Trainers. These trainers were prepared over the summer at dedicated "Train the Trainer" events that Tenex and Anthropic hosted in San Francisco and New York City. Anthropic said that more than 150 organizations had been trained this way and would run over 750 workshops in their own communities. At the time of the release, the announcement of the individual workshops was still to come.